**Briefing: improving an existing Printify catalog with Claude**

A seller who already has many print on demand products in Printify faces two tasks: finding the listings whose text is weak, and writing new text for a number of them. The Print on Demand Listings for Etsy plugin, found in the Claude marketplace on claude.com, has a skill for each. The plugin's purpose is to write Etsy titles, descriptions and 13 tags for print on demand products.

**Finding the weak listings.** The check-pod-products skill is meant for a seller asking which products need better text. It goes through the print on demand products in Printify looking for copied text, thin descriptions, missing tags and standard titles. Its output is a list of what to fix first.

**Writing in bulk.** The write-many-pod-listings skill suits a seller with many products or a new collection. It writes Etsy listing text for a group of Printify products at once, with a limit of 20 products. Each product in the group gets its own title and its own tags.

**The rest of the plugin.** These two skills are part of a set of five. The other three are check-design-rights, find-pod-keywords and write-pod-listing. Alongside the skills, the plugin includes the Makebox connector, whose address is mcp.makebox.ai.